`hooks/hooks.json` in the `engineering-workflow` example plugin, from the create-cowork-plugin skill in Anthropic's knowledge-work-plugins repository, defines one `SessionStart` hook. Its `matcher` is an empty string, and its `hooks` array holds a single entry with `"type": "command"`, a `command` and `"timeout": 5`:

```json
{
  "SessionStart": [
    {
      "matcher": "",
      "hooks": [
        {
          "type": "command",
          "command": "echo '## Team Context\n\nSprint cycle: 2 weeks. Standup: daily at 9:30 AM. Use ~~project tracker for ticket management.'",
          "timeout": 5
        }
      ]
    }
  ]
}
```

The command echoes sample team context and includes `~~project tracker`, a placeholder for whichever project tracker the user connects.